# How to check and reset a login in the MCP Inspector web client

The MCP Inspector signs in to remote Model Context Protocol (MCP) servers with OAuth and stores the resulting tokens on disk. These steps review that stored state in the web client and then remove it.

**1. Review the current state.** Open the Connection Info panel. It lists five things:

- the authorization status
- the client registration type
- the client ID
- the granted scopes
- the access token

**2. Pick a clearing control.** For the active server, the Connection Info panel offers **Clear OAuth state and disconnect**. Two more controls exist for any server that has stored credentials, connected or not: a **Clear OAuth** button on the server's card in the server list, and a **Clear OAuth** icon in the header beside **Disconnect**.

**3. Read the confirmation.** Each of these controls asks before it acts. The prompt states whether the grant, meaning the access that the authorization server approved when you consented, will be revoked along with the local state.

**4. Know what confirming does.** Clearing in the web client goes beyond deleting stored tokens. The Inspector also revokes the grant at the authorization server, following RFC 7009, unless the server's **Revoke tokens on clear** setting is off. To discard the stored credentials while leaving the grant in place, turn that setting off for the server before you clear. One further exception applies: a token bound to a different issuer than the revocation endpoint's is cleared without revocation, and the Inspector reports that.